"Build a Slack data analyst bot with Claude Managed Agents" is a Claude Cookbook recipe published on April 8, 2026. It takes the data analyst agent defined in the companion notebook `data_analyst_agent.ipynb` and wraps it in a Slack bot written with Bolt for Python, which is Slack's official framework for building apps. A person mentions the bot with a question and attaches a CSV. The bot then posts a narrative report on that data back to the same Slack thread.